**Decision guide: does your task match the Diffchecker plugin?**

The Claude plugin marketplace lists a plugin called Diffchecker. Four questions help match a task against what its listing offers.

**What kind of material do you have?** Five types are named in the listing: text, images, spreadsheets, Word documents and PDF documents. A task involving any of these falls within the plugin's stated scope.

**Do you need a comparison or a redline?** A comparison shows how two items differ, while a redline marks the changes between versions of a document. Diffchecker's listing pairs each operation with particular inputs:

- For text, images or spreadsheets, the listed operation is comparing.
- For Word or PDF documents, the listed operation is redlining.

Someone with two versions of a spreadsheet would therefore be looking at the comparison function, and someone with two drafts of a Word document would be looking at the redline function.

**Where will the work run?** The listing places it "on your computer with Diffchecker Desktop." Both operations are described this way, so Diffchecker Desktop on the user's machine is part of either job.

**Who is behind the plugin?** Its maker is Diffchecker, which has the same name as the plugin. The marketplace entry is marked "Anthropic verified."